**Prefilled hosts in Claude Tag connect forms**

The prefilled default host that some services place in a Claude Tag connect form may not match the region of the account being connected. Check it before saving. If it's wrong, replace it with the service's actual API host rather than adding the correct one next to it. Datadog shows why this matters: its key works only against the account's own Datadog site, such as `api.datadoghq.com` or `api.datadoghq.eu`.